Daniel volunteers on the media desk at his church. After each service he scrubs through the whole sermon recording to find a few moments worth sharing, then has to think up a heading and a label for each one.

Pulpit AI has a feature for this task, called video clip selection. As Anthropic's case study describes it, Claude analyzes the sermon transcript, meaning the written text of what was preached, to identify impactful moments. Video clips are then created with appropriate titles and categories.

That covers the three parts of Daniel's chore: finding the moments, naming them and sorting them. The starting point is the sermon that the pastor uploads to Pulpit AI, and clip selection is one of several features that the company offers with Claude.